**Q: My team's repo turns on a Claude Code plugin that I'd rather not run. I don't want to edit the shared file and affect my teammates. Can I opt out for myself?**

You can, through local settings. Set the plugin's id to `false` under `enabledPlugins` in `.claude/settings.local.json`:

```json
{
  "enabledPlugins": {
    "<plugin-id>": false
  }
}
```

That file applies to you in this repository only, and it has higher precedence than the project's `.claude/settings.json`. Use the same id that the project file uses. Putting `false` in `~/.claude/settings.json` won't work, because user settings rank below project settings. A `--settings` value at launch or managed settings still outrank the local file.